**Q: Which Claude models does Supermetrics use, and through which provider?**

At the time of Anthropic's case study on Supermetrics, the marketing data company accessed two Claude models, Claude Sonnet 5 and Opus 5. It reached them through Google Cloud's Agent Platform. The case study also states that Supermetrics held zero-retention agreements, and that these were with both its model providers and its cloud providers. Supermetrics is the company whose Claude connector lets marketers query live ad and analytics data in conversation.